`POST /v1/organizations/users/{user_id}/sign_out`, the beta Admin API member sign-out for Claude Enterprise, doesn't end a sign-in that is already under way. Such a sign-in can finish during the request or up to 5 minutes after it. If the audit log export or the Activity Feed shows the person signing in after the request, send it again. Sign-ins to apps such as Claude Code aren't recorded in either place, so if the person was signing in to one, resend after 5 minutes.